Read through the Compose file before you promise members an uninterrupted update of a Claude Enterprise MCP tunnel on a single Docker host. You might find that someone added a named volume to `docker-compose.yaml`, for example. That one addition means the no-gap change, which overlaps an old and a new Compose project, is unavailable, and you deploy with a gap in which new requests aren't taken. The same result follows from any of four other entries: `networks`, `container_name`, `name` or `ports`. A clean file is necessary but not sufficient, since other conditions, such as the tunnel client limit, apply too.